**Q: I keep seeing something called Fibery in the Claude marketplace. What kind of product is it?**

Fibery is a modular work platform: a place where a team builds the tools it runs on. Its Claude marketplace listing calls it "an operating system for orgs run by nerds." The listing stresses connection as a design principle, saying that everything in Fibery can link to everything else, so work never gets lost between teams. What appears in the Claude marketplace is the Fibery plugin, which connects Claude to a Fibery workspace. The platform itself is where the team's tools and data live.